A hedged verdict on a customer's health is hard to act on, and an unexplained one is hard to defend to leadership. An account health prompt in Claude Cowork can avoid both problems. Requesting the status "with the reason" supplies the justification, and restricting the choices to "red, yellow, or green" pushes Cowork to settle on a single status. The second technique is known as giving a fixed set of answers.